Cache duration selection for Claude prompt caching, 5 minutes or 1 hour, starts with counting the gaps between consecutive requests in a conversation and finding the matching pattern in Anthropic's guidance. Where one rule names the model in use and another applies to any model, the named rule wins. The decision belongs at the conversation's start. In Anthropic's test on Claude Opus 5.5, the first 1-hour turn added to a conversation cached at 5 minutes re-wrote the full 100,000-token prompt once, for $0.80 USD, while a turn that read the cache cost $0.02 USD of input.